**`<a:solidFill>` and `<a:ln>` in a filled rectangle**

`<a:solidFill>` and `<a:ln>` give a rectangle its fill and its border in the PowerPoint XML pattern of the pitch-deck skill (Pitch Agent plugin, anthropics/financial-services). Both sit inside `<p:spPr>`. The fill holds an `<a:srgbClr>` color value. The border element has its own `<a:solidFill>`, and its `w` attribute is the border width, where 12700 EMUs equals 1 point. The colors below are placeholders to replace with brand colors.

```xml
<a:solidFill>
  <a:srgbClr val="E67E22"/>
</a:solidFill>
<a:ln w="12700">
  <a:solidFill>
    <a:srgbClr val="D35400"/>
  </a:solidFill>
</a:ln>
```